**Q: I've maintained React test suites that broke on every refactor. How does an agent read component state in Anthropic's Verifiable React sample without depending on implementation details?**

It reads the DOM. In Verifiable React, the todo app in the anthropics/cwc-workshops repository, every component emits `data-verify-*` attributes that describe its state:

```html
<section data-verify-unit="TodoApp" data-verify-total="3"
         data-verify-done="1" data-verify-active="2" data-verify-filter="all">
```

These attributes form the DOM contract, the app's machine-readable surface. Here they identify the unit as `TodoApp` and report the total, done and active counts along with the current filter. Verifiers and agents read this contract rather than React internals, which keeps the surface stable across refactors: the internals can be rewritten freely as long as the contract holds. The `data-verify-*` helpers live in `src/verify/core/contract.ts`, and the README points to that file and to the `verifyAttrs()` helper.